**Briefing: what the international-expansion skill leaves to others**

*Subject.* The international-expansion skill belongs to the employment-legal plugin in Anthropic's claude-for-legal GitHub repository. It is a reference framework for planning the implementation of international hiring. Users reach it through /expansion-kickoff and /expansion-update, which load it; it is marked `user-invocable: false` and is not invoked on its own.

*Local law.* The skill says that advising on specific local employment law is outside counsel's job, not its own. It also declines to state country-specific rules from its own knowledge. Every country goes through an outside-counsel briefing request, and each substantive local-law answer comes from that briefing.

*Hiring structure.* A company hiring abroad can use an employer of record (EOR) or set up its own entity. The skill does not make that choice. It frames the question for the right decision-makers.

*Employment agreement.* The skill does not draft the local employment agreement. It flags that outside counsel must do this work.

*Engaging counsel.* Using the skill does not replace hiring lawyers in the target country. Its wording on this point is "every new country requires local counsel, no exceptions."

*What it does produce.* Within those limits, the skill maps the issues, drafts the questions to put to each stakeholder, prepares the briefing request for outside counsel, and creates a tracker that carries the project across sessions. It assumes that the decision to expand has already been made.